The Express `/webhook` handler in Zoom's Team Chat sample chatbots follows a consistent error-handling pattern, according to the samples reference in the Zoom plugin for Claude. Its work sits inside try/catch. Success returns 200, an error whose message includes "signature" returns 401, and any other error returns 500. Caught errors are logged with `console.error`.

```javascript
app.post('/webhook', async (req, res) => {
  try {
    verifyWebhook(req);
    await handleWebhook(req.body);
    res.status(200).json({ success: true });
  } catch (error) {
    console.error('Webhook error:', error);
    
    if (error.message.includes('signature')) {
      return res.status(401).json({ error: 'Invalid signature' });
    }
    
    res.status(500).json({ error: 'Internal server error' });
  }
});
```